**Architecture decision record: handling invalid thinking blocks on Claude Fable 5.2**

*Context.* Our harness, the code that builds each Messages API request for the agent, currently regenerates the tool list between requests. Claude Fable 5.2 uses preserved thinking, so its earlier thinking blocks stay in the history and depend on what comes before them. A change to the system prompt, to the tools, or to an earlier message invalidates every thinking block after the changed point. The Messages API rejects such a request by default, while the Message Batches API drops the invalid blocks by default.

*Option A: let the Messages API drop the blocks.* This is a beta setting that needs the `thinking-binding-controls-2026-08-01` header. The relevant request fragment is:

```json
{
  "thinking": {
    "block_binding": {
      "prefix_mismatch_behavior": "drop_block"
    }
  }
}
```

The rejections stop, but output tokens can rise. When Anthropic dropped earlier thinking on every turn, Claude Fable 5.2 redid the thinking and produced more output. That test is the worst case, and the real increase depends on how often a harness edits earlier turns.

*Option B: only append.* The system prompt, tools and past messages stay fixed, and new content goes at the end. No thinking is dropped, and the cache hit rate stays high. When the history needs to shrink, two methods avoid the error: context editing, and compaction that keeps no earlier turns after the summary.

*Decision.* We adopt Option B and fix the tool list at the start of each conversation. We will not rely on `"drop_block"` until we have measured output tokens with it on our own tasks.